How does a Ruby script reach Claude on Amazon Bedrock's `bedrock-runtime` endpoint when its team does not manage IAM roles or AWS credentials? It uses a bearer token, handed to the Anthropic Ruby SDK's `Anthropic::BedrockClient.new` as `api_key`:

```ruby
require "anthropic"

client = Anthropic::BedrockClient.new(
  api_key: "your-bearer-token",
  aws_region: "us-west-2"
)

message = client.messages.create(
  model: "us.anthropic.claude-opus-4-6-v1",
  max_tokens: 1024,
  messages: [{role: "user", content: "List three sorting algorithms."}]
)
puts message.content.first.text
```

Models numbered 4.6 or lower, including this one, can answer API version `2026-10-21` with a 400 error on Bedrock. The latest SDK defaults to that version, so install and pin the last major release before it.